Participants who drop out, withdraw or cross over to another study arm, along with missing data, can affect a trial's power, so a protocol has to say what impact it expects from them. If interim analyses are planned, it also has to explain how the calculations are adjusted for them, with a cross-reference to Section 9.4.6, Planned Interim Analyses. These points sit in 9.2 Sample Size Determination of FDA-Clinical-Protocol-Template.md, an asset of Anthropic's clinical-trial-protocol skill in anthropics/healthcare.